For Sealed Safety Data kept in a customer's own bucket, Anthropic's ability to decrypt depends on the customer-managed key (CMEK) attached to the Claude Platform workspace. Anthropic encrypts the content under the CMEK before it writes the content to the bucket. As a result, once the CMEK stops working, Anthropic can't decrypt that stored content, whatever happens to the bucket's key. This applies to workspaces that use customer-owned storage together with a CMEK.